**Q: My team lead asked me to explain what problems MCP Server Cards actually solve, and I only have a vague idea. What's the list?**

SEP-2127, the Model Context Protocol proposal created on 2026-01-21, names three pain points. The first is manual endpoint configuration: users must set transport URLs by hand for each server, with no standardized discovery mechanism. The second is the lack of domain-level discovery: clients cannot automatically find the MCP servers available on a domain, which blocks registry crawling and service auto-detection. The third is missing out-of-band metadata: runtime discovery needs a configured transport and a live connection, so it cannot support domain crawling, indexing or pre-connection configuration. Server Cards address these as structured metadata documents that provide static server information without a connection.